**Opus 5, Opus 5.5, Opus 5.6: anything to know about fast mode limits across these Claude models?**

Two things. First, Claude Opus 5.6 and Claude Opus 5.5 share one fast mode rate limit on platforms where both have fast mode, so `speed: "fast"` requests to either model use up the same allowance. Budget them as a single pool. Second, fast mode is in research preview for Claude Opus 5. For any model with fast mode, these limits are separate from the standard rate limits, and going over one returns a 429 error with a `retry-after` header. Your own figures are on the Rate limits page in the Claude Console. Claude Platform on AWS doesn't offer fast mode.